**Custom agents and resumed sessions in Claude Code**

A Claude Code session can run as a custom agent, selected with the `--agent` flag or the `agent` setting. When such a session is resumed, Claude Code has to find that agent again by name. It searches in a fixed order. The session's original directory comes first, provided you have trusted that workspace. The directory you resume from comes second.

A failed search doesn't block the resume. The session continues with the default tools and system prompt, which means that the tool restrictions the agent carried no longer apply. Claude Code says so in a warning that names only the directories it searched:

```text
This session was running agent 'code-reviewer', which is no longer available (no agent by that name in /home/you/project). Continuing with the default tools and system prompt — the agent's tool restrictions no longer apply. To restore it, re-create the agent, or resume with an explicit --agent <name>.
```

The fallback is not written to the session, so the same warning returns on every resume until you act on it. Two cases never show it. The built-in `claude` agent doesn't trigger it, since falling back to the default toolset changes nothing for that agent. Sessions that use `--input-format stream-json` don't display it either, because the Agent SDK supplies agents after startup.

Versions before v2.1.216 behaved differently in two ways. They continued as the default agent silently, and they looked only in the directory you resumed from. A project-scoped agent was therefore lost whenever the session was resumed from some other directory.